**Q: Skill ran, got a file id, where are my bytes? (C#, Claude API, Agent Skills.)**

They come from the Files API, in two steps. Call `client.Files.Download(fileId)` with the id of the output file, then call `ReadAsStream()` on the response that the download gives you. The Files API types live in the `Anthropic.Models.Files` namespace.

On the request side, Agent Skills are non-beta in the Claude API C# SDK, so you send them through `client.Messages.*`. The skills are listed in a `ContainerParams` object as `Skills = [new SkillParams { ... }]`, and the code execution tool type that goes with them is `CodeExecutionTool20260521`. Neither the request nor the download needs the `client.Beta` path.